An operations coordinator, Aisha, is looking at a shipping dashboard in Chrome and asks Claude about it, but she has to leave for a meeting while the work is still going. She assumes she must halt it and restart later. In Claude Cowork, changing devices doesn't require stopping a task. She can begin in the Claude in Chrome side panel, then open that same conversation on another device to see progress, answer Claude's questions, or point the work in a new direction. Her phone receives a notification when the task needs her input or finishes. Back at her desk, she opens the conversation in Claude Desktop and works with the downloaded files. The finished output can be collected wherever she happens to be.